**Trading quality against cost and wait time in a Claude feature**

Better results from a Claude feature often come with a higher bill and a longer wait for customers. A team that wants Claude to reply to support tickets faces this trade-off before building anything on Claude Platform. The smallest build makes one call and is known as a single request. The middle build chains several requests in a sequence fixed by the team's code and is called a workflow. The largest build, which chooses its own steps, is an agent.